The text editor tool, an Anthropic-defined tool for viewing, creating and editing text files, is available on every Claude model. Developers reach it through the Messages API at the `/v1/messages` endpoint, where its status is available for all models. The tool is included in the request's `tools` list with a version type such as `text_editor_20250728` and the name `str_replace_based_edit_tool`.